A 400 from the Claude API right after the advisor tool is removed from the `tools` array has a known cause. Earlier consults between the executor model and the advisor model left `server_tool_use` and `advisor_tool_result` blocks in the `messages` array, and these now point to a tool the request does not declare. It can happen after switching models, changing config, or reaching a conversation-wide cap on advisor use. Anthropic's "Best practices for computer and browser use with Claude" (May 13, 2026) calls these leftovers orphaned advisor blocks.